**Q: I'm new to this, so sorry if it's basic. If I want Claude to find an account in Atlar or pull up a particular payment, which tools in the Atlar connector should I know by name?**

Start with `search_accounts` and the four tools whose names begin with `get_`. The Atlar connector for Claude, which queries live data in the Atlar treasury platform, includes these five:

- `search_accounts`
- `get_account_groups`
- `get_payment_details`
- `get_transaction_details`
- `get_treasury_policies`

Their names line up with several kinds of data that Atlar's Claude marketplace listing says Claude can query, namely bank accounts, payments, transactions and treasury policies. `search_accounts` is the only tool in the connector's list with a `search_` prefix.